An identity administrator at a university press suspects that some Claude accounts have gone dormant and that an old admin key is no longer used. He checks by comparing exported lists from several systems.

Okta's integration with the Claude Compliance API brings Claude usage into Okta Identity Security Posture Management. It puts Claude user activity in context with signals from other identity platforms, SaaS tools, and cloud providers, in one view. Teams can detect misconfigurations and risks such as overprivileged users, dormant accounts, and unused admin keys, and remediate issues by severity.

Availability is limited. The offering is announced as soon available in beta to select customers who use Okta Identity Security Posture Management alongside either Claude Enterprise or Claude Platform. If his organization is on Claude Enterprise, its Primary Owner must enable the Compliance API from Organization settings > API before an access key is created.